An agent connected to several MCP servers through the Claude API's MCP connector may want their tools loaded on demand by tool search. There is no step of editing each tool's definition to add `defer_loading`. The choice is instead about scope: one value for everything a server offers, or separate values for particular tools. Server-wide deferral goes in `default_config`, and per-tool deferral goes in `configs`. Both live on the server's `mcp_toolset` entry.